**Q: Finance wants a rule for forecasting. Under what conditions does a server-side fallback attempt on the Claude API get charged as fast mode?**

A: Start with entries that set no `speed` of their own. Such an attempt runs, and is billed, at fast speed when two things hold: the request sets `speed: "fast"`, and you have fast mode on the fallback model. In any other case it runs at standard speed. One of those cases varies with traffic: when the fallback model's fast mode rate limit is reached, the attempt runs at standard speed even though both conditions are met. A `speed` on the entry overrides this rule. For example, `"standard"` on an entry keeps that attempt at standard speed for a fast mode request.